A corporate treasurer usually deals in dollars but now needs a view on Swiss franc swaps. She does not know which swap instruments and conventions are available for that currency in her data service.

The `/analyze-swap-curve` command in the partner-built LSEG Financial Analytics Plugin, found in the anthropics/financial-services GitHub repository, looks this up before it prices anything. In its second step, discovering swap templates, the command tells Claude to call the LSEG swap pricing tool `ir_swap` in list mode, passing the currency and the reference rate index if the user supplied one. From the response Claude extracts three things: the available template references, the index details and the conventions. Because the index is optional, the treasurer can run `/analyze-swap-curve CHF` with the currency alone. Pricing follows in the next step, which calls `ir_swap` in price mode.